An amateur-astronomy session planner is porting its backend to a new language. Comparing Claude API requests from the old and new servers, the developer sees shuffled keys and an exposure value written as `1` where it used to be `1.0`, and starts building a byte-exact serializer.

That work is not needed for preserved thinking, whose prefix check decides whether replayed `thinking` blocks are still valid. Three serialization differences pass it: JSON key order, `1` versus `1.0`, and string content versus a single text block holding the same text. These two tool inputs therefore match:

```json
{"target": "M42", "exposure": 1.0}
{"exposure": 1, "target": "M42"}
```

Other re-serialization can still be caught. To look for it, capture requests at the HTTP layer, because a capture rebuilt from ORM or domain objects hides such changes.